Monday's leadership meeting needs a revenue dashboard, and Lena, a finance analyst, has been asked to build it in Databricks and update an older one too. She wonders whether there is anything particular about how these dashboards are defined.

There is, according to the `databricks-aibi-dashboards` skill in the Databricks plugin for Claude. The skill is for creating Databricks AI/BI dashboards, also called Lakeview dashboards. Its description says it must be used when creating, updating or deploying Lakeview dashboards, and gives the reason: Databricks dashboards have a unique JSON structure.

Lena's new dashboard counts as creating and her older one counts as updating, so both fall under that rule, as does deploying them. The description also carries a warning marked CRITICAL that all SQL queries must be tested.